**Finding channels and setting retention policy in the Zoom Team Chat API**

A channel's retention policy in the Zoom Team Chat API is read with GET and updated with PATCH on `/chat/channels/{channelId}/retention`; the operation IDs are `getChannelRetention` and `updateChannelRetention`. Searching a user's or account's channels uses `POST /chat/channels/search`, named `searchChannels`. For a list of the account's public channels, the call is `GET /chat/channels`, named `getAccountChannels`. The Zoom plugin's Team Chat reference in anthropics/knowledge-work-plugins files these endpoints under the tag Chat Channels (Account-level).